Every Friday, Tomás reads through a hundred answers from his team's internal question-answering tool and ticks each one right or wrong in a spreadsheet. He wants that afternoon back.

The Claude Cookbook's guide to retrieval augmented generation (RAG), dated July 2, 2024, automates this step by using a Claude model as a judge. For each question, the judge compares the Generated Answer with a reference Correct Answer. It writes its reasoning in `<explanation>` tags and a true or false verdict in `<is_correct>` tags, with both wrapped in `<content>` tags. A shortened example:

```xml
<content>
<explanation>The Generated Answer is correct. ...</explanation>
<is_correct>true</is_correct>
</content>
```

In the recorded run, Claude 3.5 Sonnet was the judge and Claude 3 Haiku produced the answers. Tomás needs a reference answer for each question. The verdicts then give him end-to-end accuracy, and the explanations show why an answer failed.